**Writing one parser for many setting changes**

Priya maintains an internal dashboard showing when her company's Claude settings were flipped, and she has been writing a separate parser for every setting. The Claude Compliance API makes most of that unnecessary. `GET /v1/compliance/activities` returns activities in `data`, and a `ClaudeOrganizationSettingsUpdated` activity holds an `updates` array with setting-change entries. The entries for project and chat sharing, email updates, Claude Security permissions, Artifact types, browser data import and Claude Science auto mode share one shape: an optional `type` string, plus `current_value` and `previous_value`, each an optional boolean or null.

```json
{
  "type": "claude_ai_chat_org_sharing_enabled",
  "previous_value": false,
  "current_value": true
}
```

One handler keyed on `type` covers this group, provided it tolerates missing fields and nulls. Other entries in `updates` differ, and some carry arrays of strings.